**Lint rules for Claude requests that set a top-level `cache_control`**

These rules are for a static checker that inspects Claude Messages API request bodies before they are sent. They fire only when the body has `cache_control` at the top level, which enables automatic prompt caching: the system puts a cache breakpoint, the end of the cached prefix, on the last cacheable block. An "explicit marker" is a `cache_control` written on a content block, and TTL is the lifetime of a cache entry.

| Rule | Condition | API behavior | Severity |
| --- | --- | --- | --- |
| C1 | The last block has an explicit marker with a different TTL | 400 error | Error |
| C2 | The request has 4 explicit markers | 400 error | Error |
| C3 | The target is Amazon Bedrock (`bedrock-runtime`) | 400 error | Error |
| C4 | The last block has an explicit marker with the same TTL | Automatic caching is a no-op | Info |
| C5 | The request has exactly 3 explicit markers | Accepted | Info |

**On C2 and C5.** A request has 4 breakpoint slots, and the automatic breakpoint occupies one of them. Three explicit markers therefore fill the request, and C5 tells the author that a fourth would trigger C2.

**On C1 and C4.** Only the TTL separates these rules. A top-level `{ "type": "ephemeral", "ttl": "1h" }` over a last block with a 5-minute marker fails, whereas matching lifetimes make the top-level field merely redundant.

**What a clean result does not prove.** Passing every rule does not mean that content was cached. When the last block is not an eligible breakpoint target, the system walks backward to the nearest eligible block without announcing it. If no block qualifies, caching is skipped and no error is raised.